A developer of a travel-planning assistant has saved each traveler's seating and hotel preferences as documents that persist between conversations. He is now drafting a paragraph for the system prompt that spells out which folder holds them, and he worries about keeping the location correct by hand.

That paragraph is unneeded when the documents live in a memory store, the beta Claude Managed Agents feature for text that persists across sessions. Attaching a store mounts it as a directory in the session's sandbox, and the platform automatically adds a note describing each mount to the system prompt. That note tells the agent where to look.

His effort is better spent on the store's `description`, which the agent also receives and which explains the contents. On Amazon Bedrock there is no mounted directory; the agent reaches the store through service-run memory tools.